A question about Consilio data may begin at a matter, continue into a workspace and end in a document. Following that trail in one conversation with Claude, with a direct source URL cited on every record, is the capability described as "AI-powered investigations" in the Claude marketplace listing for the Aurora connector. The same listing says that when a query is ambiguous, it is narrowed automatically to the right context.